Doing a Claude Academy exercise without leaving the conversation works for most exercises under one condition: Claude is open in a recent version of the desktop app or of Chrome on a computer. Answers are temporary, since switching lessons or closing the view erases them. An exercise that can't run there is replaced by a link to it on the Academy site, and videos, quizzes, quick checks, and members-only lessons are handled elsewhere. These are the limits of the interactive card that the Claude Academy connector's `show_content` tool displays.